Three exploitable issues in one hour came from checking old fixes: a team asked a model whether each earlier fix was complete and whether it had been applied everywhere else. As the team put it, "'What have people exploited in the past' is sometimes a much easier cheat-code towards success than 'find me vulnerabilities in this codebase.'" The groundwork was a review of hundreds of past CVE and security-fix commits, condensed into what it called "bug-shape" hints. Anthropic quoted the account in its May 2026 guide on Claude Opus, "Using LLMs to secure source code".